A 400 error on a Claude request made through OpenAI SDK compatibility can come from the thinking setting. If the request asks for the mode where Claude itself decides whether to think and for how long, the compatibility layer rejects it. That mode is adaptive thinking, written as `"adaptive"` in the thinking `type`. The value is valid for `thinking` on `messages/create` with models such as Claude Opus 5.5, but a developer who carries it over to the OpenAI-compatible endpoint gets the error.